# Runbook: Tracing an Interrupt in a Managed Agents Event List

Use this runbook when someone sent `user.interrupt`, the event that halts a running agent, to a Claude Managed Agents session and the result is unclear. The history comes from `GET /v1/sessions/{id}/events`, or in Python:

```python
history = client.beta.sessions.events.list(
    session_id=session_id,
)
```

**Step 1. Check whether the session was at its budget cap.** A session with a budget pauses with `stop_reason: budget_reached` when its list cost reaches the cap. If all threads were paused there when the interrupt arrived, stop searching. The platform accepted the event, ignored it and never stored it, so it is absent from the list and had no effect. Raise or remove the budget to continue the work.

**Step 2. Search by time, not by ID.** In the current implementation an interrupt event can have an empty ID. Find it through its `processed_at` timestamp and the IDs of the events on either side.

**Step 3. Work out which threads it covered.** In a multiagent session, look at whether the sender passed `session_thread_id`. With that field, one thread was stopped. Without it, the interrupt applied to all non-archived threads, the primary thread included. A report that "everything stopped, not only the main agent" matches an interrupt sent without the field.

**Step 4. Account for open workflow runs.** If the session uses dynamic workflows and the interrupt was sent at the cap, no run was ended by it. The budget had paused those runs already.

The `stop_reason` of the turn does not confirm an interrupt: an interrupted turn ends with `end_turn`, the same value as a turn that finished by itself.